To find out which shares the owner of a member-owned Plugin has handed out, a caller of the Claude Platform's beta organization API sends a GET request with that Plugin's ID in the path. The newest grant comes at the top of the list, and older grants follow it. The endpoint that does this is called List Plugin Shares:

```
GET /v1/organizations/plugins/{plugin_id}/shares
```

Here `{plugin_id}` stands for the ID of the Plugin whose shares are wanted.